**Shift handoff: IP allowlist cleanup in progress (sample note)**

*Status.* Five minutes ago I removed two retired ranges from our organization's Claude IP allowlist with the beta Admin API. The allowlist is on. I read the list with `GET /v1/organizations/ip_allowlist`, then sent the shortened list with `POST` to the same path. The write succeeded.

*Why it isn't finished.* Allowlist changes can need up to 15 minutes to reach traffic, and that includes removals. Some connections in Claude Enterprise take longer still. Quiet logs right now don't prove that the removed ranges were idle.

*What to watch.* Look for 403 responses in our applications. If they start, find the address that is being refused and add it to the list.

*How to add it.* Read the list again and send every range plus the missing one. A `POST` replaces the entire list, so a request holding only the missing address would remove all the rest and could block our users and other systems at once.

*What the success response doesn't tell you.* The API verified a single thing: that the new list kept the address I was calling from. It does even that only while the allowlist is on. It didn't check whether anyone still used the ranges I dropped. Before writing, I confirmed that neither range was over the allowlist limits, since such a range can't be added back after removal.

*Left for tomorrow.* The data center's range is being replaced, and it is in use. Don't handle it the way I handled this cleanup. It needs the separate steps for moving traffic to a new range.